Reviewers at an architecture firm get a ticket every time a stand-in record closes, including cases that the stored history already explains. They want only the unexplained ones.

The records are row 10 placeholders from the Compliance API's daily Security posture check, each covering an attestation that the Security posture endpoint showed while the Activity Feed store lacked its activity. When two runs in a row do not show the attestation, the placeholder resolves, and by default that resolution is flagged for review. Skip the flag in three cases:

1. A newer stored activity for the control explains it.
2. An unresolved row 10 mismatch for the control explains it.
3. Both runs show `descriptive`.

For the third case, one `descriptive` run is not enough. Any resolution of this kind outside the three exceptions still goes to a reviewer.